**Worked example: a help desk assistant whose MCP server is named `localhost:8080`**

A help desk assistant built on the Messages API uses the MCP connector, the feature that gives Claude access to tools on MCP servers listed in the request. It runs on Claude Sonnet 5 and declares three servers, named `example-mcp`, `ticket search` and `localhost:8080`. The team wants to move it to Claude Opus 5.6, which rejects some server names that its current model takes.

**Sorting the names.** `example-mcp` is short and uses only ASCII letters and a hyphen. Short names built from ASCII letters, digits, hyphens and underscores need no change. `localhost:8080` contains a colon and is a name that Claude Opus 5.6 rejects with a 400 error. `ticket search` has a space, so it falls outside the known-safe pattern. The team doesn't guess: it sends one test request to `claude-opus-5-6` with that name, knowing that a failure returns a 400 error that states the naming rules.

**Fixing new chats.** The team renames `localhost:8080` to `local_tools`. For conversations that start after the switch, the new name goes in two places, `mcp_servers` and `tools`.

**Fixing open chats.** Tickets already in progress have histories containing `mcp_tool_use` blocks, which record earlier calls to a server. Each has a `server_name` field holding the old name. To continue one of these conversations on Claude Opus 5.6, the team makes the two changes above and also rewrites `server_name` in every such block that it sends back. Rewriting those blocks counts as editing earlier turns, so the team prepares to drop the blocks that fail as a result.